**Aborting a page's off-list requests from a Python driver**

Images, scripts and other requests that a page makes can face the same test as the URLs Claude navigates to. With the Anthropic Python SDK's browser toolset (beta) and Playwright, the driver aborts whatever fails the test and lets the rest continue:

```python
class MyBrowser(BetaAbstractBrowserToolset20260801):
    ...

    # Registered with context.route("**/*", self._guard)
    def _guard(self, route):
        # is_allowed(url) -> bool is the function your URL policy calls
        if not is_allowed(route.request.url):
            return route.abort("blockedbyclient")
        route.continue_()
```

Redirect hops, requests from service workers and WebSocket handshakes bypass this filter. Registration happens on the Playwright browser context through `context.route("**/*", self._guard)`.